Each term, a high school chemistry teacher builds a course page in Notion. Under it she wants a separate page for every unit, plus a small table of lab dates placed within the course page itself, and she would like a script to create both.

One parent type covers the two jobs. The Notion API reference in the notion-api skill of Anthropic's claude-tag-plugins repository gives this `parent`, the object's container, for a sub-page or an inline database:

```json
{"type": "page_id", "page_id": "..."}
```

For each unit, her script calls `POST /pages` with the course page's ID as the `page_id` parent. For the lab table it calls `POST /databases` with the body `{parent:{page_id}, title, initial_data_source:{properties}}`, where `properties` must include exactly one `title` type. The matching `child_page` and `child_database` blocks are read-only markers, so these two endpoints are how the objects get created.